Commentary in an esports match-recap app now appears word by word instead of all at once. The developer's logger used to record how much of the long team-history prompt was reused on each call, but it read those figures from a finished response object and needs a new place to look.

The figures are the prompt caching metrics of the Claude API, and their location depends on how the response is delivered. Without streaming, they sit within `usage` in the response. With streaming, they arrive in the `message_start` event, so the logger should capture them there.

The three fields are the same in both cases:

* `cache_creation_input_tokens`: tokens written to the cache when creating a new entry
* `cache_read_input_tokens`: tokens retrieved from the cache for this request
* `input_tokens`: tokens after the last cache breakpoint, neither read from the cache nor used to create one